Injecting custom audio into a Zoom Video SDK session on Linux is done with a virtual microphone, which holds an audio sender handed over by the SDK. The Linux architecture guide in the Zoom plugin for Claude keeps that pointer when `onMicInitialize` fires and clears it to `nullptr` in `onMicUninitialized()`. Sending of audio frames begins in `onMicStartSend()` and ends in `onMicStopSend()`. These four callbacks belong to `IZoomVideoSDKVirtualAudioMic`.

```cpp
virtual void onMicInitialize(IZoomVideoSDKAudioSender* sender) override {
    audio_sender_ = sender;  // Store for sending
}
virtual void onMicUninitialized() override { audio_sender_ = nullptr; }
```